# One event, many plugins: actions with a wide reach

On the Compliance API Activity Feed of a Claude Enterprise organization, the number of plugin events is a poor measure of how many plugins were affected. Actions aimed at a single plugin are recorded per plugin, while actions on a marketplace, the container that holds plugins, are recorded once.

**Narrow actions**

- Setting or removing an installation setting, which controls who can use an organization-owned plugin, emits `plugin_installation_preference_updated`.
- Deleting a plugin on its own, through the Plugins API or in claude.ai, emits `claude_plugin_deleted`.
- Giving a share in claude.ai emits `role_assignment_granted`, and withdrawing it emits `role_assignment_revoked`.

**Marketplace actions**

- `marketplace_created` appears when the first upload creates the library marketplace.
- `marketplace_updated` appears when the default installation setting changes, and also when an administrator or owner starts a synchronization in claude.ai.
- `marketplace_deleted` appears when a marketplace is deleted in claude.ai together with its plugins.

Suppose a marketplace holds 40 plugins and 30 of them inherit its default. Changing the default moves the organization-wide value of those 30 plugins, and the feed shows one `marketplace_updated` with zero per-plugin events. Deleting the marketplace later removes all 40 and yields one `marketplace_deleted`, with no `claude_plugin_deleted` for any of them.

Three more kinds of removal have no per-plugin event: a Git synchronization that drops a plugin, the deletion of a member's account, and the deletion of the organization. The Plugins API does not report deletions, and a removed plugin just stops appearing in `GET /v1/organizations/plugins`. Re-listing the whole inventory periodically is the way to detect these removals.